**Do I have to download things from my Google Drive and upload them to Claude before it starts a task, or is there a smarter way?**

Connect the app instead. In Claude, go to Customize > Connectors and connect apps such as Google Drive, Gmail, Microsoft 365 or Slack. In the new Claude experience, which merges chat and Claude Cowork, connected apps work while Claude is carrying out a task, so it can pull in what it needs along the way. With Drive connected, you could write "Find last quarter's board deck in my Drive and summarize what changed since," and Claude can fetch the deck as part of the job.